During a large batch of product-manual rewrites, an appliance maker's developer keeps refreshing `GET /v1/organizations/cost_report` to see how many dollars today's run has used. The newest entry is always yesterday.

That legacy Admin API report is daily and stops at the last UTC midnight, so it never shows the current day. It also leaves out Priority Tier costs, unlike the legacy `usage_report/messages`.

On Claude Platform, today's dollar cost comes only from `GET /v1/organizations/analytics/cost`, part of the beta Usage and Cost Analytics API. The figure is complete only up to the response's `data_refreshed_at` timestamp. Data typically lands within 4 hours and can take up to 24, so the latest part of the run may not be counted yet. Showing `data_refreshed_at` next to the total tells readers how much of the day it covers.